**First week with Claude Tag Bundles. I know a plugin by its name, but the update wants IDs. Where do those come from?**

Use the Plugins API, which returns your organization's plugin IDs as a paginated list, so go through all the pages. The IDs belong in the Bundle's `plugin_ids` field. That name changes in some SDKs: `pluginIds` in Java, `PluginIds` in C#, `pluginIDs` in PHP, and `PluginIDs` in Go. One exception matters: organizations with HIPAA readiness enabled can't use the Plugins API. The Claude Tag API itself is in beta, uses the header `experimental-claude-tag-2026-10-21`, and is available only to Claude Enterprise organizations.